**Does hiding Claude's thinking text lower my bill?**

*I assumed setting `display` to `"omitted"` makes the model think less, so I'd pay less.*

It doesn't. In the Claude Messages API, `thinking.display` controls only which text ends up inside the thinking blocks of a response. What Claude generates, what you are billed and the signature all stay the same under every setting.

The field has four values: `"summarized"`, `"omitted"`, `"updates"` and `"titles"`. The last two each need a beta header. You are free to switch the value from one request to the next.

```json
{"thinking": {"type": "adaptive", "display": "omitted"}}
```

To reduce cost, lower the effort level at `output_config.effort`, which scales down the whole response, thinking included.